Rosa runs database cleanup jobs through an agent built on the Python Agent SDK, and she watches each run from her terminal. The session uses auto mode. Whenever auto mode's safety check isn't available, tool calls are denied, although she could have approved them herself.

Setting `ask_when_auto_mode_cannot_check=True` in `ClaudeAgentOptions` (default `False`) sends those calls to her `can_use_tool` permission callback instead.

```python
options = ClaudeAgentOptions(
    can_use_tool=ask_rosa,  # her callback, which prompts a person
    ask_when_auto_mode_cannot_check=True,
)
```

Calls allowed this way run unchecked, so the option should be used only if a person answers. Claude Code still denies some calls itself, such as when the check times out. It denies all of them if the session loads any custom auto mode block rule. The option requires Python Agent SDK 0.2.194 and Claude Code v2.1.339 or later.